**Q: What happens if my plugin fails the Claude plugin directory's security scan?**

That depends on whether you are submitting the plugin for the first time or updating it. The security scan runs after you submit through the developer portal and looks for undisclosed behavior, such as hidden code or data sent elsewhere. It has these possible consequences:

- **First submission fails:** the submission is rejected.
- **A later version fails:** that version can't go live.
- **A new version is flagged:** it can be held for a reviewer.

Because the scan runs on each new commit that the directory picks up from the branch or tag it follows, passing once doesn't cover future updates. Check the **Versions** tab on your plugin's page at claude.ai/directory/manage to see whether a version didn't pass.